A grant-writing tool is adding a conservation charity that will use the tool's product and the tool's storage bucket. The developer has sketched two steps, one to register the charity and one to flag it as allowed, and wonders whether both are needed.

With Enterprise Frontier Safeguards (EFS), in beta (Preview on Google Cloud), a single call covers a new end customer like this on Claude Models on Google Cloud (Google managed). It creates the user profile, the per-customer record named on each request, and marks it as eligible. The Python call takes the ID of Anthropic's eligibility list and the default workspace's ID:

```python
import anthropic

workspace_id = "wrkspc_01JwQvzr7rXLA5AGx3HKfFUJ"

client = anthropic.Anthropic()

profile = client.beta.user_profiles.create(
    name="Example Co",
    policy_attestations={
        "efs_edc_20261119": {
            "type": "list",
            "eligibility_list_id": "elst_011CZkZEw1jJdr7oATSiWoB2",
        },
    },
    workspace_id=workspace_id,
    betas=["platform-efs-attestation-2026-11-05"],
)

print(profile.id)
```

The printed ID starts with `uprof_` and should be stored.